A graduate student in pharmacology, reviewing a draft protocol for a seminar, wants to see which rules and ethical statements it is expected to cite. Anthropic's clinical trial protocol skill, found in the life-sciences repository on GitHub, names them under regulatory references, category F of Section 11, with a target of 5-10 entries.

The list opens with 21 CFR Part 50 (Protection of Human Subjects) and 21 CFR Part 56 (Institutional Review Boards), where CFR means Code of Federal Regulations. The third entry depends on the intervention: 21 CFR Part 312 for drugs, or 21 CFR Part 812 for devices. Next come ICH E6(R2), the Guideline for Good Clinical Practice (November 2016), and the WMA Declaration of Helsinki (2013). Additional FDA or EMA guidance relevant to the intervention or indication follows.

Because the student's draft concerns a drug, Part 312 is the entry to expect.